**Q: My team finishes everything in Google Slides. The Claude Design webinar shows the process through to an export like that, right?**

Yes. Anthropic's on-demand webinar "Getting Started with Claude Design" includes a part on how to go from brief to final export. It is a live workflow that starts from an outline and ends in PowerPoint, Google Slides or another tool of the user's choice. Google Slides is one of the two destinations named explicitly, alongside PowerPoint. This workflow is one of the webinar's three topics; the other two are when to use Claude Design and how to import a company's design system.